**Decision guide: where to put a Claude Code security review**

Anthropic Deputy CISO Jason Clinton's article of July 21, 2026 describes several places to put a security check on AI-generated code. Two of them use `/security-review`, a generally available command that productizes the Anthropic security team's internal review workflow. It looks for places where potentially attacker-controllable input enters, scans for suspicious links, and then verifies its findings.

**A final step before the pull request (PR).** A CLAUDE.md file can instruct the agent to run `/security-review` last, just before opening a PR. Anthropic's team started this way.

**Review during generation.** With a security guidance plugin installed, Claude reviews the conversation and the code as it goes. It suggests security improvements and addresses common vulnerabilities in the same session that produces the code. Clinton reported that Anthropic's code-stage reviews had moved to this form.

**A harder gate at the coding stage.** Some Anthropic customers integrate `/security-review` with a PreToolUse hook, which makes the step harder to pass over. Clinton calls this effective.

**A hard gate later.** Anthropic's own team chose the test/CI (continuous integration) stage as the home of its hard code review gate.

These choices sit within four strategies that Anthropic deployed without significantly throttling development velocity:

- shift security left and integrate it with the code development stage;
- contain the blast radius with hard access and identity boundaries;
- combine automated deterministic and agentic reviews, both before and after production;
- insert humans in the loop where leverage is highest.

A team that wants enforcement while code is being written has the customers' hook pattern as a precedent. For in-session review followed by a hard gate in CI, the precedent is Anthropic's own arrangement.